**Q: I assumed that if I tell Claude I'm stuck on a concept, it just dumps a textbook explanation on me. Is that still how it goes?**

That isn't how Claude Opus 5.5 approaches someone who is stuck. Before explaining, it works out what you already know by asking diagnostic questions, meaning short probes that test your reasoning. Your answers reveal the exact point where the logic fails, and the explanation is then built from that gap. In a Claude Academy example on Bayesian reasoning, Claude posed a scenario about a disease affecting 1 in 1,000 people and a 99% accurate test. The person answered "about 99%," which exposed the misconception, and Claude showed why the answer is about 9%.